A server that receives state-change notifications from Claude Managed Agents needs four things from each message: a marker of what kind of object arrived, an identifier for the event, the time it happened, and the details. The webhook's JSON envelope supplies these at its outermost level. The marker is `type`, set to `"event"`. The identifier is `id`, such as `whe_9d5c1f7e...`. The time is `created_at`, such as `2026-03-18T14:05:22Z`. The details sit one level down in an object named `data`, which carries the specific event type and the resource IDs.